A ferry company's deployment script refuses any model that is missing from a hand-kept list, and that list holds only Claude 4-series IDs. The developer adding a sailing-schedule server to the crew agent needs to know which of them qualify.

Six do. The MCP connector of Claude Managed Agents, a beta feature (header `managed-agents-2026-04-01`) that connects agents to Model Context Protocol (MCP) servers, supports these Claude 4-series models:

- `claude-opus-4-8`
- `claude-opus-4-7`
- `claude-opus-4-6`
- `claude-opus-4-5-20251101`
- `claude-sonnet-4-6`
- `claude-haiku-4-5-20251001`

Two of the IDs end in a date and four do not, so they should be copied exactly. The developer passes one as `model` when creating the agent, for example `claude-sonnet-4-6`, declares the server in `mcp_servers` and adds its `mcp_toolset` to `tools`.